A translation agency's quoting tool got its own Claude Console workspace on Monday. Bea, who tests it with the `ant` CLI, updated the workspace ID in her saved sign-in and told the team she was done. She was only halfway there.

The CLI keeps each sign-in under a profile, and the token from `ant auth login` is scoped to one workspace. `ant profile set workspace_id` records the new target in the profile config and leaves the token as it was issued. A token for the new workspace is minted only when she signs in again under that profile:

```bash
ant profile set workspace_id wrkspc_01... --profile quotes
ant auth login --profile quotes
ant auth status
```

Because the sign-in names `quotes`, it also makes `quotes` the active profile. The `(active)` rows of `ant auth status` show which credential source and workspace won.